Which part of a Claude chat app on Amazon Bedrock actually talks to AWS Bedrock? In the typical design, the call does not come from the page that the user sees. The web interface collects what the user typed and passes it along in a request, and the machine that receives that text is the one that sends the call onward to AWS Bedrock. That middle component is the application's own server.